Jonas is building a wall display for a hospital IT office that shows open incidents and the on-call rota. He wants the display's credential to cover reading those two things, and he asks when and how that is set.

An OAuth-scoped token fits the job. According to the PagerDuty API reference in the claude-tag-plugins pagerduty-api skill, OAuth-scoped tokens specify their scopes at creation. A scope names a kind of access, and the reference gives `incidents.read` and `schedules.read` as examples.

Because the scopes are specified when the token is created, Jonas lists what the display must read beforehand and names `incidents.read` and `schedules.read` at that point. The same reference notes that OAuth user tokens use a different header form than `Token token=`:

```
Authorization: Bearer <token>
```